**Incident review (illustrative): the profile that seemed to vanish**

*Background.* The app in this example uses Linked billing in Claude Platform OAuth, a Beta Service. It ends a customer's connections (the records tying a Claude organization to a user profile) through the Claude API's unlink endpoint.

*Symptom.* After a refactor, every unlink call returned `404`, and the on-call engineer assumed the user profiles had been deleted.

*Cause.* The refactor had dropped the `anthropic-beta` header. On `POST /v1/user_profiles/{id}/unlink`, `404` has two meanings: no such user profile, or no beta header. The engineer expected `400`, which is how the status check, `GET /v1/user_profiles/{id}`, reports a missing beta header. On that check, `404` means only that the profile doesn't exist, and `400` also covers an `oauth_app_id` that isn't shaped like a client ID. On unlink, `400` concerns `oauth_app_id` being absent or not in client ID form.

*Fix.* The header was restored. `ANTHROPIC_AUTH_TOKEN` holds the access token of the app's operator service account.

```bash
curl https://api.anthropic.com/v1/user_profiles/uprof_01HV9Z/unlink \
  -H "authorization: Bearer $ANTHROPIC_AUTH_TOKEN" \
  -H "anthropic-version: 2026-10-21" \
  -H "anthropic-beta: user-profiles-search-2026-08-30" \
  -H "content-type: application/json" \
  -d '{"oauth_app_id": "clid_01ABcDeFgHiJkLmNoPqRsTuV"}'
```

*Related finding.* Both calls shared a wrapper that retried any `503`. Retrying with backoff is right for the status check. An unlink `503` may have ended only some connections, so the team now sends a revocation request to `auth.claude.com` for each `connection_id` stored before the failed call. That works at any time and leaves newer connections alone. Repeating the unlink with backoff works within a day, but it also ends any connection the customer made in the meantime.